A sign maker has two lists in front of him, his strongest customers and his weakest, and no idea what to compare them on.

The lead-finder skill in Anthropic's Small Business plugin supplies the checklist. To derive an Ideal Customer Profile, a description of the customers worth pursuing, it takes the top and bottom quartiles by value (the top 25% and bottom 25%) and compares them across every dimension available:

- Industry or trade
- Company size: employees, locations, revenue band
- Geography: distance from the owner, urban or rural
- How they arrived: referral, search, ads, walk-in
- What they bought first
- Season or month they arrived

The purpose is to find what separates the groups. The skill's guide says the useful finding is a dimension where the two quartiles genuinely differ, and those dimensions are what go into the sign maker's profile.